**Worked example: reading three MCP message logs**

Each log below comes from a client and server following Model Context Protocol (MCP) specification revision 2026-07-28. The task is to identify the message pattern, meaning the way JSON-RPC messages combine into an interaction.

**Log A.** The client sends a request. The server sends `notifications/progress`, then a response.

This is Request and Response. The server answers the request with a result or an error, and while the request is in flight it MAY send notifications scoped to it. `notifications/message` could appear in the same position. A log with no notification would be equally valid.

**Log B.** The client sends a request with id 1. The server returns an `InputRequiredResult` containing `inputRequests`. The client sends a request with id 2, and the server returns a response.

This is Multi Round-Trip Requests. The second request is a retry under a different id, and it carries the original params plus `inputResponses`. The response to id 2 ends the sequence.

**Log C.** The client sends `subscriptions/listen`. The server sends `notifications/subscriptions/acknowledged`, and later several `notifications/*` messages, each tagged with a `subscriptionId`.

This is Subscribe and Notify. The acknowledgment comes first, the stream stays open afterward, and the tagged notifications arrive on it.

**Telling A from C.** Both logs contain server notifications. In Log A they accompany a request that is still in flight and precede its response. In Log C they follow an acknowledgment on a stream that remains open, and they carry the `subscriptionId` tag.